An overnight job comparing Claude API setups for a subtitle translation tool hit its speed target at 2 a.m. with nobody watching. Its author needs to know what such a job should do next.

A measured latency search, which weighs many changes on an eval, ends in one of four cases. The plan is done, with every lever measured and the sweep and combinations run. The target is met. The budget or time is down to what was held back. Or the person who approved the search says stop. With the target met and nobody present, searching stops; with the person there, they are told and asked whether to continue, "stop here" being recommended. In the first three cases the closing stages still run, from choosing the two results through the final re-run. On a stop, nothing more is billed and the report gives what stands.